*Chatty one, sorry. We cap prompts at a fixed token number that we tuned on Claude Haiku 4.5. After switching to Claude Haiku 5.5, documents that used to pass are getting rejected by our own check. Did we break something?*

Your code is probably fine; the counting changed. A tokenizer is what splits text into tokens, and Claude Haiku 5.5 uses the newer one shared by Claude 4.7 and later models. Identical text comes out to approximately 30 percent more tokens on Claude Haiku 5.5 than on Claude Haiku 4.5.

A document that measured 40,000 tokens before now lands near 52,000. A cap tuned on Claude Haiku 4.5 therefore admits less text than it used to, so retune it against Claude Haiku 5.5 counts.